An escape hatch, in an Agent Skill on Claude Platform, is one named alternative for a special case, placed after a single default. It replaces a confusing list such as pypdf, pdfplumber, PyMuPDF, pdf2image and more. Multiple approaches should be presented to Claude only when necessary. For PDF work in Python, the instruction reads:

````markdown
Use pdfplumber for text extraction:
```python
import pdfplumber
```

For scanned PDFs requiring OCR, use pdf2image with pytesseract instead.
````